A GitHub routine in Claude Code is an automation that runs in response to GitHub repository events. Claude opens one session per pull request (PR) and continues to feed updates from that PR into the session. As a result, it can address follow-ups like comments and CI failures. Anthropic described this behavior when introducing routines in research preview on April 14, 2026.